Zoom Canvas, once connected to Claude, supports three steps of document writing according to its listing on the Claude marketplace. Users can turn ideas into drafts, they can refine content based on comments, and they can preview updates right in the chat. The listing words these steps as "Turn ideas into drafts, refine content based on comments, and preview updates right in the chat."